# Self-check: five true-or-false statements about Claude API errors

**1. An OAuth token can be placed in `x-api-key` on a raw HTTP call.**
False. An OAuth bearer token sent through `x-api-key` is answered with 401 `authentication_error`. Its place is this header:

```
Authorization: Bearer <token>
```

**2. A valid `ANTHROPIC_AUTH_TOKEN` protects a program from an outdated `ANTHROPIC_API_KEY` in the same environment.**
False. When both variables are set, the API key wins over the token (some older Claude SDK majors send both headers), so the stale key still causes a 401. Remove whichever variable is not intended. If the token is the intended credential:

```bash
unset ANTHROPIC_API_KEY
```

**3. A 401 in SDK code can be fixed without passing anything to the client constructor.**
True. Running `ant auth login` with the `ant` CLI and leaving the constructor empty is one of two standard fixes. Setting the `ANTHROPIC_API_KEY` environment variable is the other.

**4. An `anthropic-beta` value that the organization is not enabled for gets a different message from a made-up value.**
False. Both cases return 400 `invalid_request_error` with the same text, ``Unexpected value(s) `<value>` for the `anthropic-beta` header.`` The response alone does not separate a nonexistent value from one that is not enabled.

**5. Every 429 `rate_limit_error` is worth retrying.**
False. The code has two causes: too many requests, and a monthly spend cap. Only the too-many-requests case is retryable. Resending after a spend-cap 429 is the exception to the usual handling of this status.